**`jwks: {"type": "discovery"}` for EKS issuers**

Discovery mode is the `jwks` setting to use when registering an Amazon EKS cluster as a federation issuer for Workload Identity Federation on the Claude API. It fits because EKS issuers expose a public JWKS (JSON Web Key Set) endpoint. The registration holds a name, the cluster's OIDC issuer URL and the mode:

```json
{
  "name": "prod-eks-uswest2",
  "issuer_url": "https://oidc.eks.us-west-2.amazonaws.com/id/6FA42E7BFDE8549CB...",
  "jwks": { "type": "discovery" }
}
```